A QA lead notices that his nightly test agent sometimes produces thin reports. He suspects that tools are breaking midway, and he searches long transcripts each morning for error text.

The Python Agent SDK (`claude-agent-sdk`) has a hook event for this. A hook is a callback tied to an event, and `PostToolUseFailure` hooks are called when a tool execution fails. The callback receives a `PostToolUseFailureHookInput` with `tool_name` (the tool that failed), `tool_input` (the parameters that were used), `tool_use_id` (the unique identifier for this tool use) and `error`, a `str` holding the error message from the failed execution.

```python
def report_failure(hook_input):
    print(hook_input["tool_name"], hook_input["tool_input"], hook_input["error"])
```

One case is not covered: cancelling a running tool with `interrupt()` does not fire this hook, and the interruption message appears in the tool result instead.